# Refactoring note: moving the approval branch into its own function (Claude Managed Agents, TypeScript)

A hand-written event loop for Claude Managed Agents becomes easier to read once the `"ask"` case has a function of its own. That case applies when an `agent.custom_tool_use` event, the session's request to run a tool in your client, has `evaluated_permission` set to `"ask"`.

```typescript
async function handleAsk(event) {
  const approved = await approvedByUser(event.name, event.input);
  await client.beta.sessions.events.send(session.id, {
    events: [{
      type: "user.tool_confirmation",
      tool_use_id: event.id,
      result: approved ? "allow" : "deny",
    }],
  });
  if (approved) {
    await client.beta.sessions.events.send(session.id, {
      events: [{
        type: "user.custom_tool_result",
        custom_tool_use_id: event.id,
        content: [{ type: "text", text: await callTool(event.name, event.input) }],
      }],
    });
  }
}
```

Both `approvedByUser` and `callTool` are functions you supply. The first obtains a yes or no, the second executes the tool, and each receives the event's `name` and `input`.

The refactor has to preserve four behaviors:

1. The confirmation sits outside the `if`, so it goes out whichever way the decision falls.
2. Tool execution and the result stay inside `if (approved)` and use a second `send` call.
3. Every `send` keeps its two arguments, the session ID followed by `{ events: [...] }`, although each array here holds one item.
4. Calls whose `evaluated_permission` is already deny never reach this function. The server answers those itself, and the client sends nothing.

That leaves two refusal paths. One is silent, and the other produces a confirmation with `result: "deny"`. The tool stays unexecuted on both, and neither sends a `user.custom_tool_result`.